An application that trims its own history, replacing early turns with a summary or deleting them, may keep the recent turns word for word and still run into trouble on Claude models with preserved thinking. The thinking inside those recent turns came after messages that no longer exist in the request. With its preceding messages missing, that thinking does not pass what the Claude API calls the prefix check, even though the kept turn itself was never edited.